`agent="agent_abc123"` and `{type: "agent", id, version}` are the two forms of the `agent` parameter that select a saved agent, with no fields overridden, when a Managed Agents (beta) session is created. They differ in which version they pick. The bare ID string resolves to the agent's latest version, while the object is a pinned reference that ties the session to the version it states.

```python
# Python values for `agent` on client.beta.sessions.create
latest = "agent_abc123"
pinned = {"type": "agent", "id": "agent_abc123", "version": 4}
```